After lunch, an engineer at a crop-monitoring startup returns to a terminal window he opened that morning and runs `ant profile list`. The asterisk has moved to `admin`, although he signed in as an administrator in a completely different window.

This comes from the command he ran in the other window:

```bash
ant auth login --profile admin --admin
```

The `--admin` flag asks for the `org:admin` scope on top of the scopes that a sign-in already requests. A usual sign-in works in one workspace, but this one can make changes across the whole Claude organization.

The same command makes `admin` the active profile of the `ant` CLI, and other shells use that setting too. Any client there that relies on the active profile, the CLI included, can run as an admin until he switches back. When the admin work is finished, his cleanup has to undo what the sign-in changed, including the active profile.